**Q: I've been building Zoom integrations for a while and want both an app role check and a token scope check on my delete-user endpoint. I can just stack two middlewares, yes?**

Yes, and the Zoom plugin's authorization-patterns reference (anthropics/knowledge-work-plugins repository) shows exactly that arrangement as a pattern for your own backend:

```javascript
app.delete('/api/users/:id',
  requireRole(['admin']),
  requireScopes(['user:write:admin']),
  async (req, res) => {
    // Only admins can delete users
    await deleteUser(req.params.id);
    res.json({ success: true });
  }
);
```

Both middlewares are example functions defined in that reference. `requireRole` checks the role that your auth system placed on `req.user`, and `requireScopes` checks that the request's OAuth bearer token carries the listed scopes. The handler runs only for an admin whose token has `user:write:admin`.